**`message_count` in List User Activity after the session change**

`message_count` appears in both the `chat` and `sessions` objects of `chat_cowork_unified_metrics`, returned by List User Activity in the Claude Enterprise Analytics API. Once the November 20, 2026 session counting change reached a chat, the session start became the dividing line: earlier messages counted in `chat` and later ones in `sessions`. Either object's value could rise or fall. For most chats, `connectors_used_count` and `distinct_connectors_used_count` were divided at the same point, and each of those two counts, summed over both objects, could come out higher or lower.